`result.type: "stopped"` is the result that a dynamic workflow run in Claude Managed Agents (beta) ends with once it has been stopped. To bring that about, send the session a `user.message` asking the agent to stop its runs. A `user.interrupt` is no substitute, because it can stop the agent's turn but ends no run.